**Searching "Claude" in Model Garden**

A search for "Claude" in Model Garden, at cloud.google.com/model-garden, is a way to check which Claude models a region offers. The check matters because Claude Models on Google Cloud (Google managed) offers different Claude models in different regions. Google Cloud's "Anthropic Claude models on Agent Platform" page is the alternative place to confirm the same thing.